"Ask an organization owner" is roughly what a notice tells a developer at a drone-mapping firm when she opens the security review screen in claude.ai. The results are gone, there is no button to restore them, and the company's Owners are all on a flight.

The Security posture page has been turned off. In that state, every member who can see it gets no results and sees **Security Center is off**. Her only access comes from the **Security posture** row of a custom role (**Can view** or **Can manage**), so she gets the notice and no **Turn on** button.

She doesn't have to wait for an Owner. The **Turn on** button appears for Owners, Primary owners, and members whose custom role has **Owner access**, so any of those people can turn the page on, despite the notice's wording.